**I kicked off `/claude-security:attack-surface-analysis` a while ago and it's still going. Fine if I hop to another branch and keep coding?**

No, leave the repository alone until the analysis ends. While the Claude Security plugin's attack surface analysis is running, keep Claude Code open and avoid three things: committing, switching branches, and editing files. A long wait isn't unusual, because this analysis, which examines what an attacker can reach in your project and proposes ways to shrink it, may take a long time. It may also use a significant number of tokens. Plan your next run for a stretch when you don't need to change that checkout and can keep the session open throughout.